The EDR sensor integration for Claude Cowork, a beta for Team and Enterprise plans on Claude Desktop, covers one place only: the local virtual machine (VM) on the user's computer. EDR stands for endpoint detection and response. Cowork sessions in the cloud fall outside its scope, because they run in a VM that Anthropic hosts on its own servers, and an organization's sensor can't be installed in that VM.